An older Claude model ID in a pull request can mean two different things. The model may still be served while a newer one exists in its family, which makes it "superseded". Or the model-deprecations page may list it as Retired or Deprecated, which makes it "retired or deprecated". Claude has to tell these apart and name the kind it found when it runs the Claude Cookbooks `model-check` command, defined in `.claude/commands/model-check.md`.